# How to bring implementation feedback on MCP Tasks to its working group

Suppose you implemented the Model Context Protocol (MCP) extension `io.modelcontextprotocol/tasks` and found a part of its lifecycle that can be read two ways. The MCP Tasks and Events Working Group (WG) is the group that handles this, because its scope includes stabilizing the extension and promoting it into the core MCP protocol.

**1. Classify the finding.** Stabilization covers three activities: collecting feedback from implementations, resolving ambiguities, and evaluating proposed changes to the Tasks lifecycle. An unclear passage is an ambiguity, while a request for different behavior is a proposed change.

**2. Look in the right repository.** The group lists three on GitHub:

| Repository | Purpose |
| - | - |
| `modelcontextprotocol/ext-tasks` | Tasks extension |
| `modelcontextprotocol/ext-events` | Events extension |
| `modelcontextprotocol/experimental-ext-triggers-events` | Incubation |

A Tasks lifecycle question concerns the first of these.

**3. Find the meeting.** The WG holds a Working Session every week. It lasts 30 minutes and is meant for technical discussion and proposal review. Meetings are published at meet.modelcontextprotocol.io.

**4. Know who decides.** The WG Leads set meeting logistics and scheduling on their own authority, and they also decide how proposals are prioritized within the group. The technical design that answers an in-scope question is a different matter: it is decided by WG consensus.